Prompt handling in Claude Code, Anthropic's agentic coding tool, was improved in version 2.1.277 to deal with invisible characters. Invisible Unicode formatting characters and tag characters found in a prompt are removed. Claude Code then shows the cleaned prompt for review before it is sent, so the user sees the text that will go out.